**Handling unfamiliar error codes in Managed Agents on Amazon Bedrock**

Client code may meet an error code it was not written for when reading `session.error` events from the beta List Events endpoint. Two fields are enough to match on in that situation: `retry_status` and `message`. For errors that are unknown or unexpected during session execution, the `error` field has a fallback variant among its 14 options, named `BetaManagedAgentsUnknownErrorObject`.